**Must we upgrade to a 5-generation model to add image input?**

*Our production service is pinned to claude-sonnet-4-6, and a second one uses claude-opus-4-7. I was told vision means migrating to a newer generation first.*

No migration is needed, as both of those models support Claude vision. The supported 4.x models are claude-opus-4-8, claude-opus-4-7, claude-opus-4-6, claude-opus-4-5-20251101, claude-sonnet-4-6 and claude-haiku-4-5-20251001. Two of these IDs, the 4.5 Opus and the 4.5 Haiku, carry a date suffix.

Vision is a stable feature. To use it, add an `image` content block to a user message, with a base64, URL or Files API `file_id` source. If either service runs on Amazon Bedrock or Claude Models on Google Cloud (Google managed), base64 is the only source available.